**When a failed MCP tunnel token switch can't be fixed right away**

A delay in fixing a failed second tunnel client leaves a Claude Enterprise MCP tunnel on Docker Compose with the new connect token on disk, which the old client would load on restart. Take the old token from your secrets manager and enter it at this prompt, the same command used for the new token, to put it back in `data/connect-token`:

```bash
(
  sudo -v && printf 'Connect token: ' && read -rs TOKEN; echo
  [ -n "$TOKEN" ] && printf %s "$TOKEN" |
    sudo install -m 0400 -o 65532 -g 65532 /dev/stdin data/connect-token &&
    sudo ls -l data/connect-token
)
```